# The MCP Inspector catalog file

The MCP Inspector reads its servers from a catalog, its own writable list, or from a config file, which it treats as read-only. Both use the shape that MCP clients commonly use: an `mcpServers` object with one entry per server. Inspector settings sit inside each entry, next to the connection details.

```json
{
  "mcpServers": {
    "my-stdio-server": {
      "command": "node",
      "args": ["build/index.js"],
      "env": { "API_KEY": "..." }
    },
    "my-modern-server": {
      "type": "http",
      "url": "https://api.example.com/mcp",
      "protocolEra": "modern",
      "modernLogLevel": "info",
      "headers": { "X-Tenant": "acme" },
      "roots": [{ "uri": "file:///Users/me/project", "name": "project" }]
    }
  }
}
```

The first entry launches a stdio server, and the second reaches a server over HTTP. Two fields in the second entry concern the protocol era. `protocolEra` accepts `legacy`, `auto` or `modern` and defaults to `legacy`. `modernLogLevel` is the log level stamped on each request of a modern connection; it defaults to `debug` and can be turned `off`. A legacy connection ignores it.

A catalog does not always look the same after the Inspector has saved it. Any field whose value equals its default is left out, which keeps diffs small, so `"protocolEra": "legacy"` disappears on write. The value `"type": "http"` is an accepted alias of `"streamable-http"`, and the saved file carries the long form.

Writing entries by hand is optional. The Inspector's web client can import a config that already exists in Claude Desktop, Cursor, Cline or VS Code. It can also import a registry `server.json`, or a server described by its Server Card.